Engineers at a utility company already log in to AWS through IAM Identity Center, and Greg wants Claude Desktop to use that same login for model access.

He configures it in the Enterprise Admin Console, where Anthropic hosts Claude Desktop 3P settings, at **Organization settings > Desktop 3P > Connection**. Amazon Bedrock with IAM Identity Center and Claude Platform on AWS both use **Interactive sign-in** as the **Credential kind**, with four fields: **AWS SSO start URL**, **AWS SSO region**, **AWS SSO account ID**, and **AWS SSO role name**.

Bedrock Mantle is different. Its recommended credential kind is **Helper script**, and the **Helper script** field takes the path of a script that prints the bearer token. The console stores only the path, so Greg would install that script on every device, in a folder that only administrators can change.